Social proof on a landing page drafted with Anthropic's marketing plugin takes the form of a placeholder, with Claude suggesting the placement of a testimonial or stat. Around it go a headline and subheadline, copy for the hero section, 3-4 value propositions focused on benefits, both primary and secondary calls to action (CTAs), and ideas for an FAQ section. A suggested meta title and meta description cover SEO. The skill that lays out these parts is draft-content, in the anthropics/knowledge-work-plugins repository on GitHub.